**Four Industries Compared: Metric Lists in the comps-analysis Skill**

A comparable company analysis sets peer companies side by side, and the useful yardsticks change with the industry. The comps-analysis skill in the market-researcher plugin of Anthropic's financial-services repository gives Claude three lists per sector: must-have metrics, optional metrics and metrics to skip.

**Software/SaaS versus Manufacturing/Industrials.** These two sectors are close to mirror images. Software requires Revenue Growth, Gross Margin and Rule of 40 (growth % plus margin %), and it drops Asset Turnover and inventory metrics. Manufacturing requires EBITDA Margin, Asset Turnover and CapEx/Revenue, and it drops Rule of 40 and SaaS metrics. Asset Turnover is therefore mandatory for a manufacturer and skipped for a software company, with Rule of 40 treated the opposite way. Software's optional list holds ARR (annual recurring revenue), Net Dollar Retention and CAC Payback; manufacturing's holds ROA, Inventory Turns and Backlog.

**Financial Services versus Retail/E-commerce.** Gross Margin divides this pair. Retail needs it, together with Revenue Growth and Inventory Turnover, whereas financial services skips both Gross Margin and EBITDA because, in the skill's words, they are "not meaningful for banks." Financial firms instead require ROE, ROA, Efficiency Ratio and P/E, and may add Net Interest Margin and Loan Loss Reserves. Retailers may add Same-Store Sales and Customer Acquisition Cost, and they leave out heavy R&D or CapEx metrics.

**The column budget.** The skill also sets a size target called the "5-10 Rule": 10 columns in total, split into 5 operating metrics and 5 valuation metrics. The operating five are Revenue, Growth and 2-3 margin or efficiency measures; the valuation five are Market Cap, Enterprise Value and 3 multiples. Going past 15 metrics is its sign that noise has probably crept in and ruthless editing is due.